At the start of a shift, a support engineer runs his Zoom script for the first time that day and gets HTTP 429 (Too Many Requests) straight away. His script has sent nothing else, so the rejection looks wrong.

The partner-built Zoom plugin's rate-limiting guide lists this among its common gotchas. According to the guide, a 429 on the first request of the day means another app on the same account has used the quota. Zoom rate limits are per-account and shared by all users and all apps, so a colleague's integration draws from the same allowance.

A related gotcha is seeing limits that differ from the documented ones. The guide says to check the account type: Free, Pro or Business+. On the main REST API, for example, its table gives the Light request category 4/sec on Free, 30/sec on Pro and 80/sec on Business+.